A data team lead at a retailer is tired of telling the Claude owner each time a plugin changes in GitLab. He wants pushed changes to reach analysts by themselves.

The "Sync automatically" setting does this for a GitLab-synced plugin marketplace, the beta feature that lets Team and Enterprise organizations distribute plugins from GitLab. While it is on, every push to the project's default branch triggers a sync through a webhook on the GitLab project. The setting can be switched on or off later from the marketplace's menu, and turning it on sets up the webhook in the same way.

Claude creates the webhook itself if the access token can manage webhooks. That takes the Maintainer role on the marketplace project, plus either the `api` scope (legacy token) or the Webhook: Create and Delete permission (fine-grained token). Without these, someone adds the webhook by hand once.